**Q: A colleague told me the D&B Hoovers connector for Claude has tools for things like intent, site visitors and news, not only company search. Did she get that right?**

She did. The Claude marketplace listing for D&B Hoovers, a connector that brings D&B commercial intelligence into Claude, includes these seven among its 24 tools: `BomboraIntentTool`, `VisitorIntelligenceTool`, `NewsAndTriggersTool`, `TechnologiesInUseTool`, `IndustryOverviewTool`, `ProximityTool` and `UCCFilingTool`. They sit alongside company and contact tools such as `CompanySearchTool` and `ContactSearchTool`. The listing's description of the connector also mentions buyer intent, website visitor intelligence, news, trigger events, technologies in use and industry insights as things it covers.